Reading back what a user asked an agent like Claude Code or Cowork, and what Claude answered and did, takes a list of conversations and a way to pull each transcript. Claude Enterprise organizations get both, in support of data loss prevention (DLP) enforcement and electronic discovery (eDiscovery) exports; no other kind of organization can use the feature, and some products are covered in beta only. The feature is the session endpoints of the Compliance API on Claude Platform.